Some questions can be answered only by reading the AI conversations that were captured for Diversion commits, and some general questions about a repository's files are helped by combining blame with linked-trajectory analysis. For both cases, the Diversion plugin listed in the Claude marketplace for use with Claude Code provides a component named `ask-analyst`.